# Verifying whether Claude Code wrote a one-hour or five-minute cache

After changing a cache lifetime control, you can check that the main conversation really received the TTL (time to live) you intended. Claude Code counts the two kinds of cache write under separate names: five-minute writes go to `ephemeral_5m_input_tokens` and one-hour writes go to `ephemeral_1h_input_tokens`. Send a short prompt and request JSON:

```bash
claude -p "hello" --output-format json
```

Both counts are found in the result under `usage.cache_creation`.